**`platform.claude.com/keys/workload-identity` for tunnel operators**

`platform.claude.com/keys/workload-identity` is the address of the Workload identity page in the Claude Console. For MCP tunnels, a Claude Platform research preview, it is where you create the federation rule directly when the setup component will make the tunnel for you. That rule lets the setup component, which provisions tunnel credentials, authenticate through Workload Identity Federation. The page is one of two routes. If you create the tunnel yourself in the Console, you turn on **Set up programmatic access** during creation instead.